**Raising or trimming the browser use definition cost**

To shrink the roughly 6,600 input tokens that the Claude API's browser use tool adds to a request by default, a developer can disable member tools that the task doesn't need. The setting for this is `configs` on the `browser_toolset_20260801` entry. Expanding the set costs more: about 880 additional input tokens is the price of enabling all four optional members on top of the 27 that come by default.